Every current Claude model (Claude Fable 5.2, Claude Opus 5.6, Claude Sonnet 5.6 and Claude Haiku 5.5) accepts both text and image input, produces text output, and has multilingual capabilities. Beyond supporting these, the current models excel at image processing and at multilingual tasks. A developer whose Claude API workload involves pictures, several languages, or both can rely on them for that work.